"We never upgraded anything, so can we still go back to Friday's data?" asks the operator of a podcast network's show-notes agents, which run on self-hosted Claude Managed Agents.

Yes, with a database restore. A restore replaces the deployment's database with a backup and starts the release that the backup came from. The typical trigger is a rollback: you return to an older release after an upgrade, and that old release refuses the migrated database. Restoring without changing releases works as well. In that case, wherever the restore steps say "old" release or "new" release, both words mean the one release that you run.

The cost is the same either way. A restore discards everything that clients have written since the backup started. If the podcast network's backup started on Friday evening, whatever its clients wrote over the weekend is gone once the restore is done.